The `betas` list in the Anthropic Python SDK names the Claude betas that a request uses. On the `AnthropicBedrock` client, which calls InvokeModel on Amazon Bedrock's `bedrock-runtime` endpoint, you pass it to `client.beta.messages.create`, and the SDK writes it into the request body. Compaction on demand shows the pattern, and another beta works by replacing the name and the parameter. For Claude Opus 4.6, install the SDK with `pip install -U "anthropic[bedrock]<2"`.

```python
from anthropic import AnthropicBedrock

client = AnthropicBedrock(aws_region="us-west-2")

response = client.beta.messages.create(
    model="global.anthropic.claude-opus-4-6-v1",
    max_tokens=16000,
    betas=["compact-2026-09-04"],
    messages=[
        {"role": "user", "content": "Suggest tables for a library catalog."},
        {"role": "assistant", "content": "Book, Author, and Loan."},
        {"role": "user", "content": "Now list columns for Loan."},
    ],
    compaction={"type": "summarize"},
)
```